**Android Scenarios in the Zoom Plugin's Video SDK Skill**

Anthropic's knowledge-work-plugins repository on GitHub has a partner-built section, and one of its entries is the Zoom plugin, a Claude plugin for planning, building and debugging Zoom integrations. The plugin's video-sdk skill contains a short document titled "Android High-Level Scenarios", stored at `partner-built/zoom-plugin/skills/video-sdk/android/scenarios/high-level-scenarios.md`. It outlines five kinds of Android app built on the Zoom Video SDK, numbered in this order:

1. Telehealth mobile room
2. Creator live session app
3. Support escalation with media
4. Field operations collaboration
5. Education small-group Android client

Each entry consists of two bullet points that describe what the app does, without any code.

The first and third entries both describe how people arrive in a video session. In the telehealth mobile room, the two parties are a patient and a provider, and they join by appointment topic. After that, the app renders controls that are specific to each person's role, and those controls cover three functions: mute, video and share.

Support escalation with media begins in a different place. The product here is a customer support app, and the conversation starts as chat before it escalates to live video. Information travels along with that escalation: session context and metadata are carried over from the CRM record, where CRM stands for customer relationship management.

The telehealth entry therefore ties its session to an appointment topic, while the support entry ties its session to an earlier chat and a CRM record.